# Questions and Answers: Building a Client with the TypeScript MCP SDK

These answers apply to the TypeScript SDK for the Model Context Protocol (MCP), version 2.0.0 or higher, in a chatbot that also calls Claude through the Anthropic Messages API.

**Does a program need separate objects for discovering tools and running them?**
No. `Client` is the single object through which the program talks to an MCP server. One method on it lists the tools, and another calls a tool.

**What does the `Client` constructor expect?**
Its first argument identifies the client by name and version, and its second holds options:

```typescript
import { Client } from "@modelcontextprotocol/client";

const mcp = new Client(
  { name: "mcp-client-typescript", version: "1.0.0" },
  { versionNegotiation: { mode: "auto" } },
);
```

**Can `versionNegotiation` be left out?**
Leaving it out selects the SDK's default mode, `'legacy'`. A client that should probe `server/discover`, and fall back to the `2025-11-25` handshake, has to set `mode: "auto"` itself.

**Which image formats can be sent to Claude?**
The Messages API accepts four image media types: `image/jpeg`, `image/png`, `image/gif` and `image/webp`. The MCP client tutorial records them in a set:

```typescript
import Anthropic from "@anthropic-ai/sdk";

type ImageMediaType = Anthropic.Base64ImageSource["media_type"];
const SUPPORTED_IMAGE_TYPES = new Set<string>([
  "image/jpeg",
  "image/png",
  "image/gif",
  "image/webp",
] satisfies ImageMediaType[]);
```

**Why is that array followed by `satisfies`?**
The clause checks every listed string against the `media_type` field of `Anthropic.Base64ImageSource`, a type in the Anthropic TypeScript SDK. The set itself stays a `Set<string>`, so any media type string can be looked up in it.